**Q: I just inherited our Claude OpenTelemetry setup. Can I edit, pause or remove a destination in the Console, and how soon does traffic stop?**

All three are possible, given the admin role that changing destinations requires in a Claude Console organization. A destination is the OTLP endpoint that the Claude API sends spans to. On the Console's OpenTelemetry settings page, set the **Workspace** filter to **All** and click the destination. Edit its settings and click **Save** to change it.

To pause or resume it, use **Disable** or **Enable** on that page. **Delete** is in the **More actions** menu. After you disable or delete a destination, deliveries end within about a minute.